`marketplace_custom_fields:read` and `marketplace_custom_fields:read:admin` are Zoom classic OAuth scopes in the Marketplace category. Each has the description "Read custom field values". According to the Zoom plugin's scope reference in anthropics/knowledge-work-plugins, each of the two is associated with a single API, Get user's custom field values.